An expense-approval chat for a construction firm goes quiet whenever the agent pauses on a tool call. The developer built it from the first example in the hosted Session event stream guide, which closes the stream at any pause.

On a self-hosted Claude Managed Agents server, a better starting point is a loop that inspects `session.status_idle` and stops only when `stop_reason.type` isn't `requires_action`. In Python:

```python
import os

from anthropic import Anthropic

client = Anthropic()
session_id = os.environ["SESSION_ID"]

with client.beta.sessions.events.stream(session_id) as stream:
    client.beta.sessions.events.send(
        session_id,
        events=[
            {
                "type": "user.message",
                "content": [{"type": "text", "text": "Review today's expenses."}],
            },
        ],
    )

    for event in stream:
        match event.type:
            case "agent.message":
                for block in event.content:
                    if block.type == "text":
                        print(block.text, end="")
            case "session.error":
                error_message = event.error.message if event.error else "unknown"
                print(f"\n[Error: {error_message}]")
            case "session.status_idle":
                if event.stop_reason.type != "requires_action":
                    break
            case "session.status_terminated":
                break
```

`requires_action` means that the session paused for a tool call. Only the developer's code can answer a custom tool call or a confirmation request, so that handling must be added. Run the loop once the session is idle. It doesn't reconnect, and the server can close a stream after 10 minutes with no events.